**Q: We're on a Claude Team plan. I assumed each employee would type a personal API key for our MCP server into the Claude app, so we could see who did what. Will that work?**

It won't. On Team and Enterprise plans, an Owner enters a single API key for the MCP server in the Claude app, and all members share it. Every member's requests carry the same key, so a meeting room booking server, for instance, couldn't tell who made each booking. Don't rely on an API key to identify a person; its job is to block outsiders. To know who each user is, choose OAuth, which lets each person sign in with their own account and gives your server an access token that identifies that person.